During harvest, a farm sensor platform expects to prepare about 12,000 field-report prompts per minute and wants each one sized before it goes to Claude. The engineer needs to know whether the checks can keep that pace.

The token counting endpoint of the Claude API (`messages/count_tokens`), which returns a prompt's input token total, has a requests-per-minute (RPM) limit that doubles at each usage tier:

| Usage tier | RPM |
| --- | --- |
| Start | 5,000 |
| Build | 10,000 |
| Scale | 20,000 |

A load of 12,000 checks per minute exceeds both Start and Build and fits only under Scale. On Build, the platform would have to spread the checks out to 10,000 per minute or request higher limits. The calls are free on every tier, and these numbers govern counting only, since message creation has its own separate limits.